**Q: A recipe I found shrinks each finished phase's tool output to a one-liner before the next Claude API call. We use thinking. Safe to copy?**

A: That depends on your model. The recipe is client-side pruning: when a work phase completes, your code collapses bulky tool results into one-line extracts. Doing so rewrites earlier turns. On Claude models that run the preserved-thinking check, which compares the conversation as your client sent it, the rewrite invalidates every thinking block that comes after the edit. Anthropic's preserved-thinking migration guide lists this case as having no workaround. Look your model up on the Preserved thinking page before adopting the recipe. If it runs the check, server-side context editing or compaction is the safe way to clear; if it doesn't, the prune works as before.